Shoppers at a home-renovation store hold very long chats, and old lookup results pile up in the conversation. The lead developer wants those old results dropped from what the model works with, while the store's saved transcript stays complete.

The `shopping_agent_runtime` package in Anthropic's commerce-agents repository has a setting for this, `clear_tool_results_above_tokens`. When it is set, each model call also asks the API to clear old tool results from its copy of a long conversation. This is server-side context editing: the clearing happens on the API's copy, and the message list that the host stores is untouched.

The request is made only when the setting is set. It is separate from the compaction in the loop that a model before 5.5 gets, which does change the `messages` list and has the host store it again.